**Q: Camera photos in our app exceed Claude's image limits, and we need usable bounding boxes. What are the options?**

The Claude API gives you two routes, and both depend on knowing the size Claude would resize the photo to: the largest aspect-preserving size within the called model's long-edge and visual-token limits.

1. **Resize first.** Shrink the photo to that size, send it, and use the returned coordinates unchanged on the resized copy. This is the most reliable route.
2. **Rescale afterward.** Send the original, let Claude downscale it, and convert what comes back. Clamp x and y to the resized width and height, then compute `x_original = x * original_width / resized_width`, and likewise for y.

If you take the first route but want to draw on the full-size photo, apply that same formula.